# Questions and answers: preparing a SKILL.md for Code Review

These answers cover a skill included in the root `REVIEW.md` of Claude Code's Code Review with a line such as `@.claude/skills/api-review/SKILL.md`. The include applies when `REVIEW.md` is read from a protected branch.

**Does the review see my `description`?**
No. Only the body of `SKILL.md` is passed along. Repeat in the body any frontmatter the review needs, such as the conditions for using the skill.

**Will my `!` command run during the review?**
It won't. Code Review substitutes a placeholder for the entire line or block containing the command, so write out the information it would have supplied.

**What happens to `$ARGUMENTS`?**
The review gets it unchanged, like every other substitution. Use fixed text instead.

**Are scripts and linked files read?**
They aren't. Copy what matters from scripts, linked files, or `@file` references into `SKILL.md`. The review sees a repository path as plain text or a placeholder, so describe its target in words.

**Do the skill's links use up the link allowance?**
No. The limit of 64 Markdown links covers `REVIEW.md` and its other included files, and it also ignores `http`, `https`, `mailto`, and `#` anchor links. Exceeding it makes the review skip the whole root `REVIEW.md`, and the check run says the instructions weren't applied.

**Can the skill be a symbolic link?**
`SKILL.md` has to be committed as a regular text file. Replace a linked file or linked folder in its path with a copy.

**Can I include a plugin skill?**
Not directly. Guidance from plugin, bundled, or personal skills, or from other files under `.claude/`, must be copied into a file beside `REVIEW.md`.